**Q: I've used Zoom RTMS for a while. My understanding is that the per-person camera stream only gives you one person at a time, and asking for someone else replaces the first. Correct?**

Yes, that matches the `zoom-rtms` skill in the partner-built Zoom plugin of the anthropics/knowledge-work-plugins repository. Since the March 2026 protocol changes, Zoom Realtime Media Streams (RTMS) can stream one participant's camera feed when `data_opt` is set to `VIDEO_SINGLE_INDIVIDUAL_STREAM`. The skill warns that this mode supports only one participant at a time. Sending a new `VIDEO_SUBSCRIPTION_REQ` overrides the previous selection, so a second request switches the feed to the newly chosen participant and does not add a second one.